**Missing history is not a fix that held**

Having no prior record, or no history that can be searched, does not count as an earlier fix holding in the claude-for-manufacturing quality register. The value is left null in those cases and must never be read as true. The field in question is `previous_fix_held`. Alongside it, Anthropic's quality register record contract lists earlier nonconformance reports (NCRs) in `prior_ncr_refs`, taken from the NCR's `related_records`, and passes the NCR's `recurrence` value through without change.